**Q: I have a baseline score for my Claude prompt, and one answer scored low. If I tweak the prompt, can I just retest that one question?**

The workflow calls for running everything again. Step 5 of a prompt evaluation workflow for Claude is "change prompt and repeat": once a baseline score exists, you modify the prompt and run the entire process over to see whether the change improves performance. That means merging every question in the eval dataset (your sample inputs) with the revised prompt, sending each one to Claude, passing the questions and answers through the grader, and averaging the scores. Your baseline is an average across all the questions, so a full rerun gives you the matching average for the new version of the prompt.